**Letting items move through stages at their own pace**

When many items need the same series of steps, one item does not have to wait for the others before advancing. A Claude Code dynamic workflow can have one item already in its second stage while another remains in its first. The JavaScript primitive that streams items this way is `pipeline(items, stage1, stage2, ...)`. It differs from `parallel([...])`, which holds the script until an entire batch of agents has finished.